**Q: Claude found a lead in Prospector and offered to save them. If I say yes, which tool does it call?**

It calls `commonroom_create_object`. Under the contact-research skill in the partner-built Common Room plugin (`anthropics/knowledge-work-plugins`), Claude first presents the person found in Prospector, the Common Room data it searches for people who aren't in your workspace, and asks, "Want me to save [Name] as a contact in Common Room?" Once you agree, it is told to create the contact with `commonroom_create_object` and to pass `prospectorContactId`. Looking the person up in Prospector adds nothing to the workspace, so the contact exists there only after this write.